Redaction in a Claude harness belongs before the first send when it is a routine step. Preserved thinking depends on the conversation before each thinking block staying unchanged, so redacting turns that were already sent is an edit to that history. Removing a secret after the fact remains correct when one has slipped through; the routine case is the one to move earlier.